An independent bookstore generates shelf blurbs with an agent-written program that gives each title to a worker. The developer ticks off a title when the worker's returned blurb shows up in the event feed. No title ever gets ticked.

In Claude Managed Agents (beta), such a program is a workflow: the primary thread's agent writes it, the server runs it, and each worker is a thread of the workflow run. No event records the result that a run thread returned to the workflow, so waiting for one never ends.

The signal that a run thread is done is its `session.thread_status_terminated` event, found on the primary thread's stream at `/v1/sessions/{session_id}/events/stream`. The checklist should advance on that event. Termination means the thread accepts no further input, and an unrecoverable error is one possible cause, so the event marks completion without confirming what the worker returned.